"Won't all that old reasoning confuse the model?" asks the developer of a home-renovation advisor running on Claude Sonnet 5.5. She is tempted to purge earlier reasoning from each conversation to protect answer quality.

Quality isn't a reason to purge. On the Claude API, reasoning is returned in thinking blocks, and Claude Sonnet 5.5 keeps the blocks from all earlier turns by default. Keeping them has no negative effect on model performance. It also lets prompt caching hit across the conversation, whereas a dropped or cleared block causes a miss on messages from that point on.

The real cost is room: kept blocks use more of the context window, and they are billed as input. If a long renovation project approaches the window's limit, thinking block clearing is the way to change what the model retains.